`web_search_20260209` and `web_fetch_20260209`, along with later versions of these Claude API tools, support dynamic filtering on Claude 4.6 and later models, Fable and Mythos included. Under dynamic filtering, Claude writes code and executes it to filter search results. The filtering takes place before the results reach the context window, the text that the model works from. Two benefits follow: accuracy improves, and tokens are used more efficiently.